SEP-2484, a Model Context Protocol (MCP) proposal created 2026-03-27, requires a conformance scenario before an in-scope Standards Track SEP becomes `Final`, but it carries an exemption. A SEP whose normative requirements are all not protocol-observable, meaning they govern client rendering, implementation internals or similar, needs no scenario at all. The exemption depends on every requirement being of that kind, as opposed to a framework gap, where behavior is observable but the framework cannot express it yet.